**`WebSearch` output in the Python Agent SDK**

The built-in `WebSearch` tool of the Claude Agent SDK for Python returns a dict holding the search `query`, a `results` list, and `durationSeconds`, a float that gives how long the search took in seconds:

```python
{
    "query": str,  # The search query
    "results": list[str | {"tool_use_id": str, "content": list[{"title": str, "url": str}]}],
    "durationSeconds": float,  # Search duration in seconds
}
```

Items in `results` come in two forms. An item is either a plain string or a dict carrying a `tool_use_id` and a `content` list of title and URL pairs.